**Q: Am I right that the growth-pulse skill is supposed to tell the owner when a cutoff it uses hasn't been checked with them yet?**

Yes. The growth-pulse skill, part of Anthropic's small-business plugin, rates business metrics green, yellow or red using a thresholds file of small-business defaults. A cutoff in that file can carry the label "confirm with owner." According to the file, any threshold still marked that way should produce a one-line note at the top of the first pulse, meaning the skill's first report, so the owner knows to correct it. The green cutoff for win rate, 20% or higher, carries this label because win rates vary enormously by industry.